**Q: So our export script grew, and it now calls endpoints we didn't plan for. I told my manager an admin could just tick another permission box on the existing Compliance Access Key. Was I right?**

Unfortunately not. The scopes on a Compliance Access Key (`sk-ant-api01-...`) are fixed at creation and cannot change afterward. The way to gain a scope is to create a new key that carries it, then switch the script to that key.

The Compliance API's 403 `permission_error` message helps you choose. `Got:` shows what the current key holds, and `Needed one of:` (read endpoints) or `Needed:` (delete endpoints) shows what the failing endpoint accepts. Select those scopes along with the ones the script already uses, and store the new secret carefully, since it is shown in full only once.